A security team that grows after approval doesn't have to go through review again to cover its new members. The admin places them in the Claude Console workspace or the Claude Enterprise custom role where the program is assigned. Two conditions hold in every access tier: the headcount stays within the tier's limit, and everyone added satisfies the security requirements of that tier. For the two higher tiers, Red Team Access and Specialized Access, only members of the team listed in the application qualify. These are the rules for adding people under Anthropic's Cyber Verification Program (CVP).